Support mail from VIP customers, or mail that contains urgent keywords, can be picked out and labeled with one click in the chat of the email-agent demo from `anthropics/claude-agent-sdk-demos`. How far back to check is set by an optional number, `hoursBack`, which the TypeScript handler reads as `const { hoursBack = 24 } = params;`. The example action template that does this work is in `agent/custom_scripts/actions/label-urgent-customer-support.ts`; it is called "Label Urgent Customer Support Emails" and has the id `label_urgent_customer_support`.